**Three inputs for upgrading a Helm-installed MCP tunnel**

Gather three things before upgrading a Claude Enterprise MCP tunnel with Helm: the recorded chart version, the recorded chart digest and the whole values file. The first two fill the placeholders in the chart address, and the third is passed with `-f`:

```bash
helm upgrade mcp-tunnel oci://us-docker.pkg.dev/anthropic-public-registry/charts/tunnel:<chart-version>@<chart-digest> -n mcp-tunnel -f values.yaml
```

The reason for passing everything is deleted routes. Helm can keep such a route when the upgrade runs with `--reuse-values`.